**Q: When skill-creator's Post-hoc Analyzer finds several weaknesses in a losing skill, how is it meant to decide which ones matter?**

Its guidelines give three tests. The first is impact: suggestions are prioritized by which changes would most likely have changed the outcome of the blind comparison between the two skills. The second is causation: the analyzer asks whether a skill weakness actually caused the worse output or was incidental to it. The third is generalization: it asks whether the improvement would help on other evals too. Alongside these tests, the skill-creator guidelines tell Claude, acting as the analyzer, to stay objective, which they put as "Analyze what happened, don't editorialize".